meeting-ai-edit-notes is one of the skills included in the Meeting.ai plugin on the Claude marketplace. It applies when a user wants to edit, rewrite, tighten, or restructure the notes of a Meeting.ai meeting. The same skill is used for renaming a meeting and for combining several meetings into one summary, weekly digest, or project recap.